**Using the productivity plugin with or without connected tools**

Without connected tools, a user of Anthropic's productivity plugin manages tasks and memory manually. For the best experience, the plugin's README advises linking communication tools and project management tools. Three related questions are answered in one file: which alternative tools exist in each category, what an unfamiliar placeholder refers to, and which tools are connected. That file is the plugin's `CONNECTORS.md`, in the knowledge-work-plugins repository.